A PHP developer maintaining a product-description plugin for online shops sketches a migration with two buckets and three sequential calls. The design needs collapsing.

With the Claude Platform Admin API, turning on Enterprise Frontier Safeguards (EFS) for an existing workspace takes one request, which attaches the bucket and turns off Anthropic Human Review. Both storage fields in that request name the same bucket. Their spelling varies by SDK language:

| Language | First field | Second field |
| --- | --- | --- |
| API names | `safeguards_storage` | `transcripts_storage` |
| Java, PHP | `safeguardsStorage` | `transcriptsStorage` |
| C#, Go | `SafeguardsStorage` | `TranscriptsStorage` |

In PHP, she puts one bucket in both `safeguardsStorage` and `transcriptsStorage`. If the workspace already carries shop traffic, she gets those customers' user profiles approved beforehand, because Anthropic can refuse requests without an approved ID once EFS is on.